**Q: I'm confused about the MCP icon theme setting. Does "dark" mean that my icon is drawn in dark colors? And if I leave it off, does it default to light?**

No to both. In the Model Context Protocol (MCP) 2026-07-28 schema, the optional `theme` field of the `Icon` type names the background that the icon is designed for. `"light"` indicates an icon designed to be used with a light background, and `"dark"` indicates one designed to be used with a dark background.

```json
{
  "src": "https://example.com/icon-for-dark.png",
  "theme": "dark"
}
```

Those two strings are the only allowed values. If `theme` is not provided, the client should assume that the icon can be used with any theme.